# Looking Up a Skill by URI in the MCP Skills Extension

The Skills extension of the Model Context Protocol (`io.modelcontextprotocol/skills`) lets an MCP server offer Agent Skills, which are directories that contain a `SKILL.md` file and optional supporting files. SDK and host support for the extension is still being implemented. A client can learn about a skill in two ways: `skills/list` returns a catalog, and `skills/get` returns one entry for a known URI.

That URI may come from a user, from another skill, or from server instructions. Under protocol revision `2026-07-28` or later, the request looks like this (the required `_meta` request metadata is omitted for brevity):

```json
{
  "jsonrpc": "2.0",
  "id": 2,
  "method": "skills/get",
  "params": {
    "uri": "skill://code-review/SKILL.md"
  }
}
```

The reply places the skill entry under `result.skill`. Its shape matches an entry from `skills/list`, with `uri`, `frontmatter` and `resources`, and it arrives alongside `resultType: "complete"`, `ttlMs` and `cacheScope`. The same call also refreshes an entry that the client already holds.

A listing is not a complete inventory. Servers MAY return empty or partial listings, yet they MUST respond to `skills/get` for every skill they serve. Hosts carry the matching duty: they MUST support loading by URI, including skills that never appear in a listing.

Absence from `skills/list` therefore says nothing about whether a skill exists, and a host that knows a URI can load it without listing first. When the URI is unknown to the server, `skills/get` returns error `-32602` (Invalid params) and loading stops.